Marisol runs a landscaping company and wants Claude to see the jobs in her scheduling software. Claude has no connector for it, Zapier doesn't offer the action she needs, and she assumes the search is over.

One check remains before the answer is no. In Anthropic's small-business plugin, in the GitHub repository anthropics/knowledge-work-plugins, the build-connector skill's `discovery.md` sets a fixed order for finding a way into a tool. Claude first searches its native connectors, then Zapier, then looks for a documented API, which is gathered as context only and never ends the search. The fourth step is checking for a scheduled export: a report or CSV that the software sends out by itself on a timer. The guide calls this option "Underrated and often the best answer." Only when it also turns up nothing does Claude move on to telling Marisol that nothing clean exists.